The `fraud-detection` skill in anthropics/healthcare launches its investigation through the Workflow tool. It sets `scriptPath` to `${CLAUDE_PLUGIN_ROOT}/skills/fraud-detection/workflows/investigate.js` and passes six `args`, where `lob` is the line of business and `outDir` is the run directory created in step 3:

```json
{ "corpusDb": "<abs path to corpus.duckdb>", "quarter": "2026q3", "lob": "medicaid", "pluginRoot": "${CLAUDE_PLUGIN_ROOT}/skills/fraud-detection", "dataRoot": "<abs $CLAUDE_HEALTHCARE_DATA/fraud-detection>", "outDir": "<abs FRAUD_OUT_DIR from step 3>" }
```

The skill has Claude tell the user that `/workflows` shows the fan-out live.